As a latency lever, Claude API prompt caching pays off more as the cached part of the prompt gets bigger. A long cached prefix can remove a large amount of waiting. A short one may save so little time that measurement cannot detect it, even when the reduction in cost is large. For a workload where the measured seconds stay the same, caching does not count as a latency lever, and whether to keep it becomes a question of cost alone.